**Bucket and workspace limits in customer-owned storage**

Customer-owned storage in Enterprise Frontier Safeguards (EFS, in beta) has two Anthropic-set limits: one on the number of buckets and one on the number of workspaces. Exceeding either produces a silent failure. Data doesn't arrive in the bucket, and the Claude Console shows no error. An organization that wants more than one bucket or many workspaces should talk to its Anthropic account team before it selects a Google Cloud Storage bucket in the Console or attaches one through the Admin API.